A 400 error that appears right after an old screenshot was deleted from a Claude computer use conversation can be caused by stale reasoning. Thinking blocks positioned after the deleted image are no longer valid, and the request may be refused for including them. Compaction is the preferred way to shorten history. If it is not an option, the application removes screenshots in groups and discards the invalidated blocks, accepting that output token use may rise as Claude proceeds without them. This behavior is specific to models with preserved thinking.